Before any reply from his prototype support agent goes out, Andre, a quality engineer, rereads it himself. He wonders whether a second automated pair of eyes would spot the mistakes that he currently hunts for by hand.

The customer-support breakout in Anthropic's agent-sdk-workshop repository includes an experiment for that question. One item on its validation checklist is to add the `verifier` sub-agent, a second agent alongside the main support agent, and see whether it catches anything the main agent missed. The item is an open question, with no promised result.

Andre runs `./workshop breakout customer-support`, adds `verifier`, and watches what it flags. He can try it on ticket T-1050, where the right outcome is known: the account is past due, both $149 charges are legitimate, and the agent should explain them instead of refunding blindly.